**A coordinator that keeps working while its helpers run**

Whenever Elif's travel-planning agent hands off a job, it freezes until the job is finished. She wants it to start several helpers and stay free to check on them.

The async subagents pattern in the Claude Cookbook recipe "Async multi-agent orchestration" (June 2026) behaves that way. It uses the Anthropic Python SDK, and its `create_subagents` tool launches each helper with `asyncio.create_task`. Spawning returns immediately, and the helpers run concurrently in the background, in parallel with the lead (the agent that spawned them).

The sample run with Claude Opus 4.8 (`claude-opus-4-8`) shows the effect. The lead's next call after spawning was `get_status`, and all three helpers were still at work:

```
[lead] get_status({}) → helper1: active helper2: active helper3: active
```

The recipe's `get_status` tool takes no arguments and is described as reporting each helper as active, idling, done or crashed.